**State file trouble in `axt-verify`: is it always the same exit code? Our disk went read-only and I got a different number than I expected.**

Reading and writing are treated differently by the verifier for the Access Transparency transparency log (in beta). The state file, set with `--state`, holds the last verified checkpoint and the run's progress.

| Problem | Exit status |
|---|---|
| State file cannot be read | `2` |
| State file belongs to another origin | `2` |
| Flag missing or malformed | `2` |
| `ANTHROPIC_COMPLIANCE_ACCESS_KEY` not set | `2` |
| State file or `--save` file cannot be written | `3` |

Status `2` is a usage or configuration error. Status `3` means the run could not complete, which fits a failed write: restore write access and run again.